**The eligibility rule for promptable offerings**

Promptable offerings hand end customers (your own customers) something close to general API access to Claude, and those customers decide what it's used for. For that reason, every one of them must be eligible for Enterprise Frontier Safeguards (EFS) when you first serve them with EFS. Eligibility for zero data retention (ZDR), which applies to certain models, works under the same rule. End customers who aren't eligible aren't shut out: you can serve them with standard data retention and human review, as described at https://support.claude.com/en/articles/15425695-covered-models.